A team lead wants a set ceiling on how much Claude reasons per task in Claude Desktop's Code tab. She set `MAX_THINKING_TOKENS` to `8000`, then to `16000`, and noticed no difference on Sonnet 4.6.

Sonnet 4.6 uses adaptive reasoning, which controls thinking depth itself. On models with adaptive reasoning, Claude Code ignores the number in a positive `MAX_THINKING_TOKENS` value.

On Opus 4.6 and Sonnet 4.6, she can switch to a fixed thinking budget by setting `CLAUDE_CODE_DISABLE_ADAPTIVE_THINKING` to `1`, for example among her saved local environment's variables:

```text
CLAUDE_CODE_DISABLE_ADAPTIVE_THINKING=1
MAX_THINKING_TOKENS=8000
```

This won't carry over if the team moves to other models. Fable models, Sonnet 5 and later, Haiku 5.5, and Opus 4.7 and later always use adaptive reasoning and have no fixed-budget mode.